Stopping a queued or in-progress memory curation job in Claude Managed Agents takes effect at once: a `pending` or `running` dream (research preview) switches straight to `canceled`. Repeating the request on that canceled dream changes nothing, so a retry is harmless. A 400 comes back instead if the dream has already ended as `failed` or `completed`. In Python, the operation is the dreams cancel method:

```python
client.beta.dreams.cancel(dream.id)
```